The postmortem-report skill in the "Ship Your First Managed Agent" workshop fixes where the finished report is saved:

```
/mnt/session/outputs/postmortem.pdf
```

The skill gives a reason for the location, in its own words: "Only files under `/mnt/session/outputs/` reach the user." A PDF that the agent wrote to another directory of its sandbox would therefore not be delivered to the person who asked for it.